**`peerDependencies` of the Claude Agent SDK for TypeScript**

`@anthropic-ai/sdk` and `@modelcontextprotocol/sdk` moved from `dependencies` to `peerDependencies` in version 0.3.143 of the Claude Agent SDK for TypeScript. Runtime was unaffected, because both packages are bundled. npm, bun and pnpm install them automatically. The exception is yarn classic, whose users should add the two packages explicitly to get full TypeScript type resolution:

```bash
yarn add @anthropic-ai/sdk @modelcontextprotocol/sdk
```